**`/loop` and recurring scheduled tasks: time limit**

`/loop` and recurring scheduled tasks in Claude Code run for up to 30 days as of version 2.1.330, on the condition that their session keeps running. The earlier limit was 7 days. The release also changed them to say when they end. The longer limit is not applied backwards: a task made before 2.1.330 still ends at 7 days.